A `system.message` can be sent together with a tool call's result in a Claude Managed Agents session with async tools (beta, header `managed-agents-2026-04-01`). Its timing deserves attention: the `system.message` can take effect before the agent reads the output of the script. A client that pairs the two shouldn't assume that the agent has already seen the script's output at the moment the system message starts to apply.